To keep a slow site export from blocking the conversation, the developer of a website builder planned to split `export_site` into two tools, one to start the job and one to check on it, and to rewrite both schemas.

Async tools on the Claude Messages API need no such rewrite: nothing in the tool's definition changes. A call becomes async through its answer. The application replies with a `tool_result` block whose `status` is `"running"`, then later sends another `tool_result` block for the same call. The one addition to `tools` is the wait tool, which has to be declared.

```json
"tools": [
  {
    "name": "export_site",
    "description": "Export a site. A run takes minutes.",
    "input_schema": { "type": "object", "properties": { "site": { "type": "string" } }, "required": ["site"] }
  },
  { "type": "wait_20261101", "name": "wait" }
]
```

The first answer to the call:

```json
{ "type": "tool_result", "tool_use_id": "toolu_01", "content": "Export started.", "status": "running" }
```